**The `unanswered` annotation for `AskUserQuestion`**

`unanswered` is a field that an application on the TypeScript Agent SDK sets on a skipped question's entry in `updatedInput.annotations` for the built-in `AskUserQuestion` tool, which asks the user clarifying questions. It makes a skip distinguishable from a real answer in the `tool_use_result` field. It goes alongside a description of the skip in `answers`, not in place of one. Set it only when `SDKSystemMessage.capabilities` lists `ask_user_question_unanswered_v1`.

```typescript
annotations: { "Which database should I use?": { unanswered: "skipped" } }
```